**Q: For an unbiased review in Claude Code, isn't running /clear exactly the same as using a subagent?**

Not exactly, because the cost differs. Anthropic's April 2026 guide to subagents says the `/clear` command resets context and conversation history and provides a similarly unbiased slate, but that history is lost entirely. A subagent, an isolated Claude instance with its own context window, achieves the same fresh perspective while the main conversation stays intact. The guide credits subagent review with cleaner, more objective feedback because the subagent doesn't inherit the primary conversation's assumptions, context or blind spots.